**Q: I'd like to play a pre-recorded clip into a Zoom meeting as though it came from my webcam. Is there an example in Anthropic's plugin repo that covers that kind of thing?**

Yes. The Zoom plugin at `partner-built/zoom-plugin` in the GitHub repository anthropics/knowledge-work-plugins has a Windows Meeting SDK skill with an example file called `send-raw-data.md`. It shows how to send custom video and audio into a Zoom meeting as a virtual camera or a virtual microphone, meaning that your program supplies the picture and sound. Streaming pre-recorded video files is the first use it lists. The other four are AI-generated video or audio, custom video effects, screen capture injection, and audio playback into meetings.